`stop_reason: "schema_enforcement_failed"` is a rare outcome in the Claude Messages API, returned when Claude's output doesn't match your schema. The right handling has two parts: discard the response, and don't execute any tool calls that it contains. This sets it apart from `tool_use`, where the application is expected to run the tool and return its result.